**Skills bundled with ClickHouse Best Practices?**

The Claude marketplace listing for the ClickHouse Best Practices plugin shows six skills under "What's included":

- `chdb-datastore`, for filtering, grouping, aggregating or joining tabular data, or speeding up slow pandas
- `chdb-sql`, for running SQL on local files, URLs, S3 paths or remote databases
- `clickhouse-architecture-advisor`, for designing ClickHouse architectures
- `clickhouse-best-practices`, for reviewing schemas, queries or configurations
- `clickhouse-js-node-coding`, for application code that uses the ClickHouse Node.js client
- `clickhouse-js-node-rowbinary`, for code that reads and writes RowBinary streams

Two of the names start with `chdb`, two start with `clickhouse-js-node`, and the remaining two cover design and review work.